A clinic that stops handling one practice area can keep its case history accessible and still have that template hidden from routing by `/client-intake`, the intake command of Anthropic's legal-clinic plugin. The way to do this is an `[Archived]` mark, which Claude is instructed to offer whenever a user asks to drop a practice area. The instruction comes from `/legal-clinic:customize`, whose guardrails forbid deleting any section of the clinic profile.